**Q: My draft newsletter says a strategy "will grow" over time. Would the compliance checklist in Claude for Financial Advisors object, and what should I write instead?**

A: It would flag that phrase for rework. The SEC compliance checklist in the compliance skill of Anthropic's Claude for Financial Advisors plugin (a July 2026 snapshot of the rules) treats "will" followed by an outcome as a language red flag in client-facing content. Its two examples are "will outperform" and "will grow." The checklist prefers three alternatives: "designed to," "seeks to," or "historically has." In the newsletter, "will grow" could become "seeks to grow" or "is designed to grow."